Three parameter shapes cover the user events in the Zoom Video SDK for Linux, as listed by the Zoom plugin's API reference in anthropics/knowledge-work-plugins. Arrivals and departures come with the user management helper (`IZoomVideoSDKUserHelper*`) and an `IVideoSDKVector<IZoomVideoSDKUser*>*` list, through `onUserJoin` and `onUserLeave`. A host change comes with the helper and a single `IZoomVideoSDKUser*`, through `onUserHostChanged`. Manager and name changes carry nothing but the `IZoomVideoSDKUser*`, through `onUserManagerChanged` and `onUserNameChanged`. All five belong to the C++ callback interface `IZoomVideoSDKDelegate`.

```cpp
virtual void onUserHostChanged(IZoomVideoSDKUserHelper* pUserHelper,
                              IZoomVideoSDKUser* pUser) = 0;
virtual void onUserNameChanged(IZoomVideoSDKUser* pUser) = 0;
```